Some MCP servers authenticate with a fixed token, for example an API key, a personal access token or something similar. A Claude Managed Agents (beta) vault stores such a token together with the server URL, and no refresh settings are involved. This Python SDK call saves a Linear key into a vault created earlier:

```python
bearer_credential = client.beta.vaults.credentials.create(
    vault_id=vault.id,
    display_name="Linear API key",
    auth={
        "type": "static_bearer",
        "mcp_server_url": "https://mcp.linear.app/mcp",
        "token": "lin_api_your_linear_key",
    },
)
```

The credential type for this case is `static_bearer`.